**Stopping a recurring report or seeing what is scheduled**

A marketing team may set up a Monday metrics digest in a Slack channel and later want to end it, or want to see which recurring posts exist. Both actions are available in Claude Tag, the product behind @Claude mentions in Slack. Work that was scheduled with a message to @Claude, the weekly campaign metrics digest included, can afterwards be listed and can be canceled.